To keep a 5-minute prompt cache entry readable past its window without generating any output, a request can be sent partway through the wait. Anthropic checked this on October 20, 2026, using a 10,000-token system prompt on Claude Haiku 5.5, Claude Sonnet 5.5, Claude Opus 5.5, and Claude Fable 5.1. Left alone, the entry was gone at 8 minutes and the prefix was written again, 12 times out of 12. It was still fully readable at 8 minutes after a request at minute 4, which read everything, wrote nothing, and set `max_tokens: 0`.